**IDs from my self-hosted Claude Managed Agents server look like `sesn_local_01…`. Is that a bug? The hosted service doesn't put "local" in there.**

That's the default, and you can change it. The `server.id_marker` setting decides what comes after the prefix in every ID the server creates. Its default value, `local`, produces IDs such as `sesn_local_01…`. Setting it to `none` produces `sesn_01…`, the same form the hosted service uses.

In the server's YAML settings file:

```yaml
server:
  id_marker: none
```

Restart your servers after the edit so the change applies. The setting also has an environment variable, `CMA_SERVER__ID_MARKER`, which overrides whatever the file says.